A wedding-planning chat tidies its transcript before every request: it fixes typos in old messages and saves only the visible replies. When a couple upgrades their plan mid-chat, the app switches models and sends just the last few turns.

All of these habits need to go on Claude Opus 5.6. Messages API code arriving from Claude Opus 5.5, 5, 4.8, 4.7, 4.6, 4.5, 4.1, Claude Sonnet 5.5, or Claude Sonnet 5 should leave earlier turns unchanged and send every thinking block back. Thinking blocks are the parts of a response that hold the model's reasoning, so the app's database has to store them next to the visible text.

The upgrade path falls under a rule that holds for any starting model: when a conversation changes models, keep sending the full history. The planner's switch to `claude-opus-5-6` should carry the whole conversation.